Some setup answers cannot be given with a quick tap. A contracts team's playbook, its escalation matrix and its seed agreements, the signed contracts shared as examples, have to be typed out, described or supplied as documents, unlike a yes/no, a dollar number or an A/B/C choice. For these longer answers Claude is instructed to announce "This one needs a typed answer — I'll wait" and not to move on before a response arrives. The rule comes from the cold-start-interview skill of the commercial-legal plugin in anthropics/claude-for-legal on GitHub.